Engineers using a codebase-audit tool tire of approving each costly multiagent run, where several agents work on one task. The developer adds a session toggle so that, while it is on, the assistant may launch those workflows unprompted, and needs a way to tell Claude Opus 5.6.

Mid-conversation system messages in the Messages API can grant this standing consent. The pattern has three parts, each a `"role": "system"` entry appended to `messages`: a grant when the mode starts, a short refresher every several turns, and an exit notice when the mode is switched off.

```json
{"role": "system", "content": "Audit mode is on. You may launch multiagent workflows without asking."}
```

```json
{"role": "system", "content": "Audit mode is off. Ask before launching multiagent workflows."}
```

Later system messages take precedence over earlier ones in a conflict, and the top-level `system` field stays unedited, preserving the prompt cache.